**The smallest Claude Code self-hosted environment**

*Q: What's the bare minimum to try a self-hosted environment? Do I need a cluster?*

No cluster is needed. The smallest working Claude Code self-hosted environment (public beta, Team and Enterprise plans) is one runner, the process that executes sessions, on a single host running one test session.

You work in two places. On claude.ai you create the environment, check its status, and route a session to it. In a terminal on the host you do everything involving the runner.

Treat that setup as a trial. Before you connect real repositories or internal systems, work through production hardening, which covers security posture, egress control, git credentials, and orchestration.